**Q: Any Mythos model for the SDK browser toolset on Claude Platform on AWS?**

None. Claude Platform on AWS lists no Claude Mythos model for the browser and computer use toolsets, the beta classes in the Python and TypeScript SDKs that let Claude work in a browser or on a desktop. It supports them through the Messages API on these eleven models:

- Claude Fable 5.2, Claude Fable 5.1 and Claude Fable 5
- Claude Opus 5.6, Claude Opus 5.5, Claude Opus 5 and Claude Opus 4.8
- Claude Sonnet 5.6, Claude Sonnet 5.5 and Claude Sonnet 5
- Claude Haiku 5.5

If the agent needs Mythos, Amazon Bedrock lists Claude Mythos 5.1 and Claude Mythos 5 for the toolsets, also in beta. The Claude API lists those two plus Claude Mythos 5.2.